**Q: I started the computer-use-demo container from claude-quickstarts and the chat never shows up. Could it be that I didn't give it an API key?**

That fits a gotcha the demo's `verify` skill describes. The Streamlit sidebar requires a non-empty API key for the Anthropic provider before it renders the chat. Setting `ANTHROPIC_API_KEY` in the container's environment pre-fills that field. The skill's own `docker run` command does so by forwarding the variable from the shell with this flag:

```sh
-e ANTHROPIC_API_KEY=$ANTHROPIC_API_KEY
```